Priya coordinates volunteers for a community library. She built a shift-planning skill while chatting on Claude.ai, and a colleague is making a similar one in Cowork. Neither uses Claude Code, and both worry they cannot turn their work into something installable.

According to the skill-creator skill in Anthropic's anthropics/claude-plugins-official repository, they can. Its packaging script, `package_skill.py`, works anywhere with Python and a filesystem. It is run like this:

```bash
python -m scripts.package_skill <path/to/skill-folder>
```

On Claude.ai, Claude can run the script and Priya can download the resulting `.skill` file. In Cowork, packaging works for the same reason: the script needs only Python and a filesystem. Other parts of the skill-creator workflow do change between environments, such as blind comparison, which is skipped on Claude.ai, but packaging is available in both.